**Q: I'm new to this. Can I tell how much of our connector traffic only reads data and how much doesn't?**

The Claude API's Get Connector Usage endpoint (`GET /v1/organizations/analytics/connectors`, Claude Enterprise plan, `read:analytics` scope) sorts connector tool calls into three buckets, based on a tool's read-only annotation:

- `read_call_count`: a trusted read-only annotation marked the call read-only.
- `write_call_count`: a trusted annotation marked it not read-only.
- `unclassified_call_count`: the call had no trusted read-only annotation.

All three are call counts, not distinct users. Every call recorded on a classified surface lands in exactly one bucket, so they sum to the day's classified calls. The fields are null when the read/write split is not enabled for your organization or the day predates 2026-05-29.